"Tune one model before you add a second" is the ordering rule for combining models on the Claude Platform. Step one is a sweep of effort levels on the model already in use, and most workloads end there. Step two applies only if that sweep shows a gap: price the stronger model running alone at low effort. A two-model pairing comes last, and it is worth building only if it beats the single model's whole curve of score against spend.